Third shift at a machining plant clocks in at 23:00 and works past midnight. Its supervisor wants to know which date her crew's parts are counted under in the daily history.

The pulse day record of the claude-for-manufacturing plugin, the daily row that the morning plant pulse writes for each site, answers with two required fields. `production_day` is the production day under the site's day-boundary rule from `## Plant context`, not the calendar day on which the run happened. `day_boundary` is a string that states the convention used:

```yaml
production_day: 2026-08-30
day_boundary: "day starts 07:00; third shift (23:00) belongs to the day it started"
run_timestamp: 2026-08-31T04:12:00-04:00
```

In this example the run took place on August 31, yet the record covers August 30. Under this convention, her crew's output belongs to the day the shift started. Another site's rule could differ, and its record would say so.